**How closely should you check what AI gives you?**

The nature of the request, the stakes involved, and how readily the output can be verified together determine how much checking an AI answer needs. No single level of scrutiny fits every task, and checking matters because AI has limitations alongside its capabilities. Matching your review to those three factors is how Anthropic's AI Fluency approach answers the question of trusting AI output. It comes up when writing an AI diligence statement, where you explain what AI did and how you verified it.